`/litigation-legal:legal-hold` is the command for legal holds in the `litigation-legal` plugin from Anthropic's anthropics/claude-for-legal repository. It takes a slug identifying the matter and has four flags:

```
/litigation-legal:legal-hold [slug] [--issue/--refresh/--release/--status]
```

With these, the command issues, refreshes, releases or reports holds. It writes a `.docx` and updates the plugin's matter log.